Ablation is the method Anthropic's data team uses for every structural decision about its analytics skill, as reported June 3, 2026. The team holds the offline eval set fixed, varies exactly one component and compares pass rates; each run takes an hour. Typical decisions include which sources to expose, whether a sub-agent earns its latency, and whether to merge two skills. The approach also applies per PR: every meaningful skill edit gets a before/after run on the relevant eval slice, with the delta in the PR description, catching well-intentioned additions that make things worse.